What did a multiagent session cost? In Claude Managed Agents (beta), looping over the session's threads and totaling their costs gives an unreliable answer. A `SessionThread` might carry no `usage` at all (it is optional, as is `stats`), the thread figures leave out the session running time that the session total includes, and rounding is applied to every figure separately. The number to report is the authoritative one on the session itself, its `usage.list_cost`.